**Worked example: the tau2-bench sanity-check one-liner**

To confirm from disk that thinking and effort settings reached the agent, the eval-audit-and-sweep skill in Anthropic's "Picking the Right Model" workshop offers this command as an alternative to reading the terminal's `Agent Performance Metrics` panel:

```bash
python3 -c "import json,glob; p=sorted(glob.glob('data/simulations/*/results.json'))[-1]; d=json.load(open(p)); s=d['simulations'][0]; out=sum((m.get('usage') or {}).get('completion_tokens',0) for m in s['messages'] if m.get('role')=='assistant'); print('file:',p); print('output_tokens:',out); print('cost:',s['agent_cost'])"
```

The first statement globs `data/simulations/*/results.json`, sorts the matches and keeps the last one. After loading the JSON, `d['simulations'][0]` selects the first simulation.

The `sum(...)` expression applies the skill's rule for output tokens: add `usage.completion_tokens` over messages whose role is `assistant`. Writing `(m.get('usage') or {})` lets a message without usage data count as zero.

The final print shows `s['agent_cost']` unchanged. tau2-bench stores that field as a pre-computed dollar amount, so no re-pricing step is needed.

Suppose the run was task 0 with the environment variables `TAU2_AGENT_THINKING` and `TAU2_AGENT_EFFORT` set. The skill supplies two reference costs for that task: roughly $0.12 for opus-4-7 with adaptive thinking and high effort, and roughly $0.018 for haiku-4-5 with neither knob. It says that a cost landing between those two while thinking/effort is set means the variables didn't reach the call.